Replit set out to solve a problem that, in the telling of Anthropic's case study, AI coding tools had left open. AI made writing code faster for developers, but setting up environments, configuring deployments, debugging across files and managing infrastructure remained out of reach for people with no engineering background. Replit's answer was an AI agent that could own an entire development cycle, which required a model with enough reasoning depth to hold a complex project in working memory for hours at a time.